Priya builds an operations agent for a freight company. It needs about 600 tools across warehouses, carriers and billing, and she has written a keyword filter that guesses which tool definitions to send with each request. The filter misses often.

Tool search in the Claude Agent SDK replaces that filter. Rather than placing every tool definition in the context window at the start, the agent searches the tool catalog and loads only the tools a task calls for. This on-demand discovery lets one agent work with hundreds or thousands of tools, up to a catalog of 10,000.

Priya can register all her tools and delete the filter, because tool search is on by default. It supports Opus 4, Sonnet 4, Haiku 4.5 and later models (Opus 4.5, Sonnet 4.5, Haiku 4.5 and later on Google Cloud's Agent Platform). Microsoft Foundry deployments hosted on Azure don't support it.